It is Friday afternoon, and Kwame, a hobbyist who builds tools for his board-game club, wants to add scoring guidance to his Claude Code plugin with as few files as possible. He asks what the bare minimum is. The example-skill template in Anthropic's claude-plugins-official repository answers that a plugin skill, meaning guidance Claude uses on its own based on task context, requires exactly one file: SKILL.md, the main skill definition.

It goes in its own subdirectory under `skills/`:

```
skills/
└── skill-name/
    └── SKILL.md          # Main skill definition (required)
```

Kwame replaces `skill-name` with a folder name for his own skill and writes his guidance in SKILL.md. The template lists every other file, such as a README.md or helper scripts, as optional, so he can skip them for now.